**Q: So I gave my mod's button a hotkey and told my team to just hit the key, and everyone on VS Code says nothing happens. How are they supposed to trigger it?**

They click it, or they press Enter once the button has focus. The Claude Code VS Code extension ignores `hotkey` on a mod's `Button` element and draws the button as if the prop weren't set.

The full list of `Button` props it ignores is `hotkey`, `plain`, `autoFocus`, `action`, `hover`, `variant` and `role`. Since `autoFocus` is on that list, setting it won't give the button focus in VS Code, so Enter works only after the button has received focus another way. If your `ui.render` tree includes hint text about the shortcut, that hint won't be accurate for VS Code users.